Setting up a sprint-planning assistant, a developer copies a per-tool settings block from the agent's web search configuration into the block for Asana, keeping a `type` field and an `allowed_domains` list. Those fields don't belong there. In Claude Managed Agents, Asana is reached through an MCP (Model Context Protocol) server, and its tools are configured in the `configs` array of an `mcp_toolset`.

Each entry in that array takes only three fields: `name`, `enabled` and `permission_policy`. The `name` is the bare tool name, exactly as the MCP server reports it. Entries have no `type` field, and they accept none of the web settings that `web_search` and `web_fetch` take in the prebuilt agent toolset. A correct entry, with `create_task` standing in for a reported name, looks like this:

```json
{ "name": "create_task", "enabled": true, "permission_policy": { "type": "auto" } }
```